**Q: I opened the SKILL.md for `investigation-add` in Anthropic's employment-legal plugin and it's very short. The real procedure must be defined in another skill, right?**

Yes. In the Employment Counsel plugin of anthropics/claude-for-legal, `investigation-add` holds only four brief instructions and two usage examples. The detail sits in the `internal-investigation` reference skill, which contains the detailed needle-finding process, the log entry format, the surface-ratio rules and the sources-checklist tracking.

The closing note in `investigation-add` points to that reference skill and says to "load it before doing substantive work." Its numbered instructions match this: step 2 tells Claude to load `internal-investigation` and run Mode 2 (Add data). To learn how entries in an investigation log are formatted or what the surface-ratio rules are, read `internal-investigation`.